A parent organization is the entity in which single sign-on (SSO) settings for Claude and Claude Console are stored. Those settings aren't limited to one organization: several Claude or Console organizations can be linked to the same parent, and they then share its domain verification and its SSO configuration. The arrangement is useful for a company that has a Claude organization on a Team or Enterprise plan as well as a Claude Console organization, because both can rely on one set of verified domains and one SSO setup.